**Reading the result of a spend limit write**

After a successful call to `POST /v1/organizations/spend_limits` (Set Spend Limit, a beta Claude API method), the 200 response shows the limit as configured. An example body holds `id`, `amount`, `currency` such as `"USD"`, `is_enabled`, `period`, `scope`, and the timestamps `created_at` and `updated_at`. It also holds `auto_raise`, which nests `expires_at`, `spend_limit_increase_request_id`, and `reverts_to`, itself an `amount` with `"type": "amount"`. The top-level `type` is `"spend_limit"`, and the object's name is `BetaSpendLimit`.